`skill_id` is the field that identifies a skill in the `skills` list of a Managed Agents agent definition. For a custom skill, marked `"type": "custom"`, its value is the skill ID from the Skills API, such as `"skill_abc123"`. The reference is passed to `agents.create()`, shown here with the Python SDK:

```python
agent = client.beta.agents.create(
    name="Financial Agent",
    model="claude-opus-5-6",
    system="You are a financial analysis agent.",
    skills=[
        {"type": "custom", "skill_id": "skill_abc123", "version": "latest"},
    ]
)
```

An Anthropic skill uses the same field differently: its `skill_id` is a skill name such as `"xlsx"`.